The bakeoff in the Claude Code Migration Kit, which diffs a rule-following translation against a native one made without the rules, is invalid for redesign migrations. In that setting the diff measures the redesign, not the rules. The kit's substitute has two parts: adversarial review of the design doc itself, and disposable full runs. A disposable run means running the whole migration cheaply, reviewing what came out, fixing the rules and throwing the run away.